**I stored an MCP OAuth credential in a vault through the Claude API. Is there an endpoint for checking it?**

There is. The Claude API's beta Vaults API has an operation named "Validate an MCP OAuth Credential". It is a POST request to the credential's path with `/mcp_oauth_validate` added at the end:

```
POST /v1/vaults/{vault_id}/credentials/{credential_id}/mcp_oauth_validate
```

The path takes two identifiers, `{vault_id}` for the vault that holds the credential and `{credential_id}` for the credential being validated. The final segment is written with underscores, as `mcp_oauth_validate`. Among the endpoints of the beta Vaults API, this validation operation is listed for credentials and has no counterpart for vaults.